`/claude-api hillclimb` and `/claude-api migrate` are two of the commands that `/claude-api build-eval` points to after it hands over an eval and a baseline score. All three belong to the claude-api skill. The first applies when the user wanted the eval in order to hill-climb on it. The second applies when the eval was meant for a move to a newer model and that move has not happened yet.